**Calling Archive Tunnel with curl**

Archive Tunnel in the Claude API can be called from curl as an empty POST, which irreversibly archives the MCP tunnel whose ID is in `$TUNNEL_ID`:

```bash
curl https://api.anthropic.com/v1/tunnels/$TUNNEL_ID/archive \
    -X POST \
    -H 'Content-Length: 0' \
    -H 'anthropic-version: 2026-10-21' \
    -H 'anthropic-beta: mcp-tunnels-2026-06-22' \
    -H "Authorization: Bearer $ANTHROPIC_API_KEY"
```

`Content-Length: 0` marks the empty body, and the API key travels as a bearer token. The Tunnels API is in research preview, requires the beta header shown and may change without a deprecation period.